**Download File on Google Cloud (Anthropic managed)**

On Google Cloud (Anthropic managed), the beta Files API's Download File endpoint is reached through `claude.googleapis.com`. The URL path names the project, the location `global` and the workspace ID, followed by `/invoke` and `/v1/files/$FILE_ID/content`. The bearer token is the access token printed by `gcloud auth application-default print-access-token`.

```bash
curl https://claude.googleapis.com/v1/projects/$ANTHROPIC_GOOGLE_CLOUD_PROJECT/locations/global/workspaces/$ANTHROPIC_GOOGLE_CLOUD_WORKSPACE_ID/invoke/v1/files/$FILE_ID/content \
    -H 'anthropic-version: 2026-10-21' \
    -H "Authorization: Bearer $(gcloud auth application-default print-access-token)"
```